A grant writer has built an Agent Skill that shapes funding proposals, and so far she has judged it only by reading a few outputs. She wants a repeatable check. Anthropic's skill-creator helps her write evals, which are tests that check Claude does what the author expects for a given prompt. She defines some test prompts, adds files if the task needs them, and describes what good looks like. Skill-creator then tells her whether the skill holds up. In her case, a test might pair a request for a proposal summary with a sample brief and her description of an acceptable result. Anthropic notes that the process will feel familiar to anyone who has written software tests.